Marit maintains an internal code-search server built on the Model Context Protocol (MCP). It asks connected clients which folders the user has open, and she has heard that this mechanism is going away. She needs to know how much time her team has before planning the next two quarters.

The mechanism is MCP's Roots feature, through which a client tells a server which directories and files it considers relevant. Roots is deprecated as of protocol version `2026-07-28`, through SEP-2577. Deprecation does not remove it immediately. The MCP feature lifecycle policy keeps Roots in the specification for at least twelve months after that revision's release, and only then does it become eligible for removal. Marit can count on that minimum window, and she can use it to migrate, which existing implementations SHOULD do.